**All my Claude Code prompts go through our LLM gateway without trouble, so the network is obviously fine. Why does `/fast` say `Fast mode unavailable due to network connectivity issues`?**

Working prompts only prove that the path to your gateway, the proxy set in `ANTHROPIC_BASE_URL`, is open. Claude Code's fast mode availability check takes a different route: it ignores `ANTHROPIC_BASE_URL` and contacts `api.anthropic.com` directly. On a network that blocks direct outbound traffic to that host, the check fails while inference requests keep succeeding through the gateway.

You have two ways out. If egress is blocked, get `api.anthropic.com` added to the network allowlist. The alternative is to set one of Claude Code's fast mode skip variables.